Pressing Enter without pasting anything creates no Secret when you use the command below, which stores a replacement connect token for a Helm-installed Claude Enterprise MCP tunnel whose token you manage yourself.

```bash
(
  printf 'Connect token: '; read -rs TOKEN; echo
  [ -n "$TOKEN" ] && printf %s "$TOKEN" |
    kubectl -n mcp-tunnel create secret generic "tunnel-connect-$(date +%Y%m%d%H%M)" \
      --from-file=connect-token=/dev/stdin
)
```

Given a real token, it makes a Secret in the `mcp-tunnel` namespace (substitute your install name if it differs), named `tunnel-connect-` plus a timestamp, with the key `connect-token`, and `kubectl` reports that name. The guard against empty input is `[ -n "$TOKEN" ]`.